**Parallel cloud sessions and rate limit consumption**

Claude Code cloud sessions, which run Claude Code on cloud infrastructure, can work on multiple tasks in parallel. Doing so consumes more of your rate limits, in proportion to the amount of work running at once. Because cloud sessions share rate limits with the rest of the account's Claude and Claude Code usage, the extra consumption comes out of the same limits that apply to everything else you do with Claude on that account.